`resources` and `vault_ids` are two array parameters of the Claude API's beta Update Deployment endpoint, `POST /v1/deployments/{deployment_id}`, for Claude Managed Agents. `resources` lists session resources, which can be GitHub repository, file or memory store resources, with a maximum of 500. `vault_ids` lists vault IDs as strings, with a maximum of 50. Each is a full replacement, each is preserved when omitted, and each is cleared by an empty array or null:

```json
{"resources": [], "vault_ids": null}
```